A database constraint in a car-rental concierge bot allows only one open key incident at a time. When a second "key refused" notice came from Anthropic with no all-clear in between, the insert failed and the handler crashed.

Encryption key events from organization webhooks, in beta on the Claude API, don't always alternate. Either one can be missed, so an endpoint might receive `external_key.failed` twice in a row, or `external_key.recovered` with no `external_key.failed` before it. The recovery event, for instance, might be skipped when no request uses the customer-managed encryption key within about a day of the last refusal.

The handler should accept any sequence. For either event it returns `2xx`, then calls `POST /v1/organizations/external_keys/{external_key_id}/validate` with `data.id` and an Admin API key or an `org:admin` token. It acts on the returned `status`, checking each workspace that uses the key after a `success`.